Including Model Context Protocol (MCP) resource content in the prompt gives users a smoother experience than having the AI model make separate tool calls to access document contents. A resource is information an MCP server exposes so that a client can add it to a prompt. Once it is added, the content becomes part of the initial context, which allows immediate responses about the data.